`caption-enable`, `caption-language-lock` and `caption-host-disable` are three caption events of the Zoom Video SDK for Web that each pass a boolean. The first reports captions being enabled or disabled, the second the host locking or unlocking the transcription language, and the third the host disabling captions. The Zoom plugin's transcription guide uses them to show or hide the caption UI and to disable or enable the language selector.

```javascript
client.on('caption-enable', (isEnabled) => {
  if (isEnabled) {
    showCaptionUI();
  } else {
    hideCaptionUI();
  }
});

client.on('caption-language-lock', (isLocked) => {
  if (isLocked) {
    disableLanguageSelector();
  } else {
    enableLanguageSelector();
  }
});

client.on('caption-host-disable', (isDisabled) => {
  if (isDisabled) {
    hideCaptionUI();
  }
});
```